**Can someone trace a concrete case? One history, three requests: Claude Fable 5.1, Claude Opus 5.5, Claude Fable 5.1 again. Which thinking gets read?**

Assume the full, unchanged history goes to the Claude API each time, with preserved thinking on both models.

1. Claude Fable 5.1 reads its earlier block, thinking 1, and writes thinking 2.
2. Claude Opus 5.5 can't read Claude Fable 5.1's blocks, so thinking 1 and thinking 2 go unread. No error occurs, and it writes thinking 3.
3. Claude Fable 5.1 reads thinking 1, 2 and 3, then writes thinking 4.

The last request includes the block from Claude Opus 5.5 because Claude Fable 5.1 can read that model's thinking, even though the reverse isn't true.